**Q: I tried `new Client(maxRetries: 5)` in the Claude API PHP SDK and it isn't accepted. Where do retry settings go?**

The constructor of `Anthropic\Client` has no `maxRetries:` argument, and it has no `timeout:` argument either. Both are options that live inside `requestOptions:`, an array of settings for how requests are made:

```php
use Anthropic\Client;

$client = new Client(requestOptions: [
    'maxRetries' => 5,
]);
```

If you leave it out, `maxRetries` is 2. You aren't limited to setting it for the whole client: `create()` and the other methods accept `requestOptions:` too, so one call can carry its own settings. Be aware that the PHP SDK doesn't enforce the `'timeout'` option, so a working timeout has to be configured on the HTTP client.